Scoring by match to a reference measures imitation, not correctness, when the references in an eval are some model's outputs. Anyone interpreting the scores therefore needs to know who or what produced the expected answers. Record whether a human wrote them, a human verified them, or a model generated them, and in the last case say which model. This tag is the provenance of the eval's ground truth.